An on-call rotation lead wants to estimate how much time an AI tool might save in the first stretch of an outage, when engineers are still working out what went wrong.

Ramp's experience with Claude Code gives an early, hedged figure. Ramp connected Claude Code to its observability stack, such as Datadog and Sentry, through Model Context Protocol (MCP) servers, which let it gather logs, error reports and system metrics during incidents. Anthropic's customer story reports that early observations suggested this integration could reduce initial incident triage time by up to 80%. The reason given is that on-call engineers can quickly understand complex system issues without manually piecing together data from multiple sources. The lead should treat 80% as an upper bound from early observations at Ramp, covering initial triage.